**`"aws"`, `"gcp"`, `"azure"`: what each `type` selects**

`"aws"`, `"gcp"`, and `"azure"` are the three `type` values for `provider_config` when a customer-managed encryption key (CMEK) is added to Claude Platform through the Admin API. They select AWS KMS, Google Cloud KMS, and Azure Key Vault respectively. The key has to exist in that service beforehand. The Admin API call then adds it as an external key, as in this Python SDK example for AWS KMS:

```python
external_key = client.organization.external_keys.create(
    display_name="<friendly-name>",
    geo="us",
    provider_config={"type": "aws", "kms_arn": "<key-arn>"},
)
```